**When should my loop stop listening?**

*Building a little terminal UI for Claude Managed Agents. I want to print what the agent says, show which tool it's running, and quit when it's done. Which fields?*

Three event types in the Claude Managed Agents (beta) stream cover that. An `agent.message` event holds blocks in `event.content`; print `block.text` for blocks of type `"text"`. An `agent.tool_use` event names the tool in `event.name`, such as `write` or `bash`. `session.status_idle` means the agent has finished, so break there. In Python, with `stream` opened by `client.beta.sessions.events.stream(session.id)`:

```python
for event in stream:
    match event.type:
        case "agent.message":
            for block in event.content:
                if block.type == "text":
                    print(block.text, end="")
        case "agent.tool_use":
            print(f"\n[Using tool: {event.name}]")
        case "session.status_idle":
            break
```